If the Claude Console for Claude Models on Google Cloud (Anthropic managed) can't connect and prompts you to try again, one cause is a skipped option on Google's consent screen. That screen might appear as you open the Console, asking you to allow it. Choose the same Google account you use in the Google Cloud console. Before clicking **Continue**, select this checkbox whenever Google displays it: **See, create, edit, and delete your Anthropic-managed Claude Platform resources**.